Telling token spending apart from web search, code execution or session usage in a Claude API cost report depends on how the request is grouped. On the legacy `GET /v1/organizations/cost_report` endpoint, `description` must be among the `group_by[]` values. Without it, the `description` and `cost_type` fields both come back `null`. With it, `cost_type` reads `"tokens"`, `"web_search"`, `"code_execution"` or `"session_usage"`.

```bash
curl -G https://api.anthropic.com/v1/organizations/cost_report \
    -H 'anthropic-version: 2026-10-21' \
    -H "Authorization: Bearer $ANTHROPIC_API_KEY" \
    -d 'starting_at=2025-08-01T00:00:00Z' \
    -d 'group_by[]=description'
```